**Q: Our REVIEW.md has grown pretty long, and I suspect Code Review isn't seeing all of it. Is there any way to know?**

Check the Code Review check run. The Claude Code 2.1.280 release of September 22, 2026 improved it to report when instructions from REVIEW.md were cut, or left out of a review, because they exceeded a size limit. The message names both the file and the limit. So your suspicion is plausible: oversized REVIEW.md instructions can be shortened or omitted, and the check run tells you which file was affected and what limit it went over.